HIPAA readiness rules out Enterprise Frontier Safeguards (EFS): an organization with it turned on can't get this Claude Platform beta. Some Anthropic access programs are also incompatible with EFS, while the Cyber Verification Program is one that can be used alongside it. Because of these limits, a company should tell its Anthropic account team or Anthropic support which programs its organizations use.